**What do `fdis_`, `svac_` and `wrkspc_` refer to in a federation rule?**

*Reviewing a teammate's Anthropic rule for our AKS pods on Entra Workload Identity. I follow `name` and `match`, but not the rest.*

These are the remaining fields of the example rule:

```json
"issuer_id": "fdis_...",
"target": {
  "type": "service_account",
  "service_account_id": "svac_..."
},
"workspace_id": "wrkspc_...",
"oauth_scope": "workspace:developer",
"token_lifetime_seconds": 600
```

The `fdis_...` value points to the federation issuer registered for your Microsoft Entra tenant, `svac_...` identifies the service account that the rule targets, and `wrkspc_...` names the workspace. The example sets the scope to `workspace:developer`.

`token_lifetime_seconds` is easy to misread. It sets how long the Anthropic access token returned by the exchange lasts, and the Anthropic SDK refreshes that token for you. It does not control the Entra token's lifetime.